Cash-flow-snapshot, in Anthropic's small-business plugin, maps additional data sources in `reference/v2_sources.md`. They are extra legs into the same model, and the forecast logic does not change. Shopify supplies payments inflow timing, often the largest single inflow for a commerce business, which settles on a delay worth modeling. NetSuite is a ledger of record, common at the larger end of the segment, providing AR (accounts receivable), AP (accounts payable), fixed costs and the cash balance via reports and SuiteQL. Xero, also a ledger of record, provides aged receivables, bills, bank balances, and the organisation's currency and financial year.